The Rejoin Pattern in the Zoom plugin's Contact Center iOS examples implements `application(_ app: UIApplication, open url: URL, options:) -> Bool`. Its body is one line: it passes the opened URL to the root view controller, `rootVC`, which handles rejoining a video session, and it returns the result of that call.

```swift
func application(_ app: UIApplication, open url: URL, options: [UIApplication.OpenURLOptionsKey: Any] = [:]) -> Bool {
    return rootVC.handleRejoinVideoOpenURL(url)
}
```